**Finding where an organization's Plugins live**

Plugins are kept in plugin marketplaces, some belonging to the organization and others being members' personal ones. A single Claude API request, `GET /v1/organizations/plugin_marketplaces`, enumerates both kinds together, placing the newest marketplace at the start. Within the beta Organization endpoints, the call goes by the name List Plugin Marketplaces.